A support engineer at a software reseller is reading a log full of identifiers from different Claude API calls and needs to pick out the ones produced when people were asked to join the organization. Those come from the Create Invite endpoint, POST `/v1/organizations/invites`. Its response carries `"type": "invite"`, a value that is always the same for invites, along with an `id` string. In an example response the ID begins with `invite_`:

```json
{
  "id": "invite_015gWxCN9Hfg2QhZwTK7Mdeu",
  "email": "user@example.com",
  "status": "pending",
  "type": "invite"
}
```

The snippet shows only some of the returned fields. Checking `type` tells the engineer that an object is an invite, and `id` says which invite it is. An identifier such as `user_01WxYzAbCdEfGhJkMnPqRsTu` in the nested `created_by` object refers to the User who sent it.